A spreadsheet built by an engineer at a code-review startup predicts that her Claude API agent will cost a hundredth of today's bill once it stops paying full price for resent conversation history. The result looks too good, and she wants a check before showing it to her manager.

The feature she is estimating is prompt caching, which reprices already-cached input at the model's cache-read rate. In an agent loop every turn resends the growing conversation, so the effect is large, but Anthropic's published range is a several-fold cost reduction at high cache hit rates. That range works as a sanity bound on any estimated caching ceiling, the most the change could save. A hundredfold estimate sits far outside it, so she rechecks which input she counted as shared and byte-stable. Current figures for the range are on Anthropic's Cost Optimization page.